A design agency building agents on Claude Managed Agents (beta) wants only known networks to reach its account. A developer proposes saving the office address today and adding the rest next week, although several colleagues work from home.

That plan would lock people out. IP allowlisting (beta) makes covered endpoints reject requests from unlisted addresses, and the list applies to the whole organization. Any address left off loses access to the covered endpoints and to the Claude Console.

The safe order has two steps:

1. Collect the public IPv4 and IPv6 addresses or ranges that traffic leaves from, for every network the agency uses. Home and mobile addresses need care, because they can change without notice.
2. Have an organization admin add all of them before saving the allowlist.

For Managed Agents, the feature works only on the first-party Claude API.